Two versions of a published MCP server such as `1.0.0-beta.1` and `2.1.3-alpha` both parse as valid semantic versions, so their order can be read from the strings themselves. For a pair like this, the MCP Registry recommends (SHOULD) that aggregators, meaning services built on its server listings, apply semantic versioning comparison rules. Published timestamps are the recommended tool only when neither version is semantic, and the rule favoring a version marked "latest" appears ahead of both in the list. The registry has not reached general availability and may still reset data or make breaking changes.